A stack trace belongs in an Anthropic Cookbook notebook only when error handling is being demonstrated. Verbose debug output should be absent, while relevant API responses should be visible. In the code itself, API keys must not be hardcoded, variables should carry meaningful names, and comments should explain "why" and not "what". All of these are items under Code Quality and Output Management in the checklist of the cookbook-audit skill, part of the anthropics/claude-cookbooks GitHub repository.